A credential stored in a vault keeps its type through every update. A static bearer token credential can't be turned into an MCP (Model Context Protocol) OAuth credential or an environment variable credential by updating it through the Claude API. A request that sends new authentication settings therefore repeats the kind the credential already has: `"mcp_oauth"`, `"static_bearer"` or `"environment_variable"`.

```json
{"auth": {"type": "environment_variable", "secret_value": "NEW_SECRET"}}
```

The field that states the kind is `type`, inside the `auth` object of the beta Update a Credential endpoint.